Hannah maintains a dashboard that counts how often her team's agent was stopped from running a tool. Her code searches the text of each tool result for words like "denied" or "cancelled", and she doesn't trust it to survive a change of wording.

The Claude Agent SDK for TypeScript offers structured data for this job. Version 0.3.216 added a `tool_result_meta` sidecar to user messages, that is, extra data carried beside the result itself. It holds `non_execution_kind` and `user_feedback`, and it exists so that consumers can classify denied, interrupted or cancelled tool calls without string-matching the result prose. With 0.3.216 or later, Hannah can drop the keyword search and base her counts on the `tool_result_meta` fields of the user messages that she receives.